Catching and taking down sophisticated threats in the inbox, while business keeps moving, is how Doppel describes the goal of one of its defenses in its Claude Marketplace listing. Doppel, whose social engineering defense platform is powered by Claude, characterizes this inbox protection as self-healing. The defense goes by the name Email Security and sits alongside Digital Risk Protection and Human Risk Management.